**How to give a new hire the right workspace access on Claude Platform**

Workspaces divide a Claude Platform organization's API usage by project, environment or team. A new member's access depends first on their organization role, so start there.

1. **Check the organization role.** An organization admin receives Workspace Admin in every workspace automatically, and an organization billing member receives Workspace Billing automatically. Someone with the organization user or developer role has to be added by hand to each workspace they need.
2. **Pick the team's workspace.** Giving each department its own workspace supports cost allocation and access control. Engineering might have developer access, data science might hold its own API keys, and support might have limited access for customer tools.
3. **Choose a workspace role.** Four roles can be given to an organization user or developer: Workspace Admin, Workspace Developer, Workspace Limited Developer and Workspace User. Workspace Billing is not a choice here, because it comes only from holding the organization `billing` role.
4. **Let Claude Code handle its own workspace.** Anthropic creates a workspace called Claude Code the first time any member signs in to Claude Code with a Claude Console account, and it adds each member who signs in that way. Claude Code's API keys, usage and rate limits stay there, apart from the organization's other workloads.

One caution applies before step 2. Team setups like these depend on workspace roles and API keys, and both work differently on Claude Models on Google Cloud (Anthropic managed) and on Claude Platform on AWS. If your organization uses either platform, find out how access works there before you plan the team's workspace.